**`limit` on List Bundle Targets**

`limit` is an optional numeric query parameter of List Bundle Targets, the beta Claude API endpoint that lists the Slack channels and Slack workspaces a Claude Tag Bundle is attached to. It controls how many items one page holds. Accepted values run from 1 to 100, and the default is 20. This request asks for the largest page:

```bash
curl "https://api.anthropic.com/v1/organizations/claude_tag/bundles/$BUNDLE_ID/targets?limit=100" \
    -H 'anthropic-version: 2026-10-21' \
    -H 'anthropic-beta: experimental-claude-tag-2026-10-21' \
    -H "Authorization: Bearer $ANTHROPIC_API_KEY"
```